A newsroom's headline-suggestion tool has prompts tuned over many months for an older Claude model. The developer wants to switch to a newer one and rework the prompts until her test scores are at least as good as before. Her instinct is to change the model name and then tweak wording wherever cases fail.

This is a model migration: moving to a newer Claude model and tuning prompts for it. The `/claude-api hillclimb` flow fits, since it runs a fixed eval, reads the failures, applies a change and repeats.

A migration adds one requirement. The changes proposed in each round need to account for the new model's breaking changes and its behavioral shifts. She should therefore review both for the model she is adopting alongside the hill-climbing work, and let them inform each edit she tries on the headline prompts.